**Q: The documentation page for thinking block-binding controls exists and looks complete. That means I can rely on them on Claude Models on Google Cloud (Anthropic managed), right?**

Not on that evidence alone. Thinking block-binding controls (`thinking.block_binding` plus `input_transformations`) are marked unconfirmed on this Anthropic-operated platform, meaning not verified either way. A page's existence doesn't change that. Check whether the page names this platform specifically.

If the page doesn't name it, the feature stays unconfirmed, and the same holds for a feature that has no documentation page at all. In either case, report the status to your team or users as unconfirmed and test the feature before relying on it. Managed Agents webhooks, also unconfirmed here, follow the same rule.